An office manager in Edinburgh has been asked whether a lawyer has looked at the vendor AI agreement she plans to sign. None has, and she doesn't know where to find one.

The `/vendor-ai-review` skill in Anthropic's `ai-governance-legal` plugin (`anthropics/claude-for-legal` repository) includes a pointer for non-lawyers who need an attorney, solicitor, barrister or other authorised legal professional. It describes the professional regulator's referral service as the fastest starting point and lists these bodies:

- United States: the state bar
- England & Wales: the SRA or the Bar Standards Board
- Scotland, Northern Ireland, Ireland, Canada or Australia: the Law Society
- elsewhere: the jurisdiction's equivalent

For the office manager, that means the Law Society. Claude gives this pointer as part of the message shown to non-lawyers before it recommends signature, alongside a 1-page brief for the attorney.